The Claude Tag API includes operations for reading and replacing the GitHub repositories of a Claude Tag Bundle, the object that gives Claude repository access wherever it's attached in Slack. With them, your own systems decide which repositories each Bundle holds, so Claude can work with each team's code from Slack. The feature is in beta under the header `experimental-claude-tag-2026-10-21`, and only Claude Enterprise organizations can use it.